Reading the logs of a test server, Aylin, a part-time administrator for a web agency, sees connections that open and then drop without a username ever appearing. She starts drafting a rule to block whatever is causing them.

Before she does, she should consider that her designers and developers use Claude Desktop's SSH sessions, which run Claude Code on a remote machine such as this server. Claude Desktop tests the SSH port by opening a connection to it and closing that connection without sending anything. In the SSH server's log, such a test shows up as a connection that closes before any login.

The entries can be Desktop's port tests, though the pattern alone doesn't prove it. Real logins from Claude Desktop appear in the same log and look like logins from a terminal.